**How to announce a Claude Enterprise domain claim to employees**

A domain claim brings everyone who signs in to Claude with the company's email domain into the company's Claude Enterprise organization. Employees who signed up for personal Claude accounts with a work address are affected, so send them a notice before you initiate the claim. The aim is that nobody learns about the change only after their old account is gone.

Write the notice in five parts:

1. **What is happening.** Give the date: "On [date] we're bringing accounts on the [company] email domain into the company's Claude organization. From that date you have a 30-day window to move your account." The date matters because the window opens when you initiate the claim.
2. **The choice.** Explain that each person can bring existing conversations and projects into the new organization account or start fresh. Warn them that custom skills and connected apps won't carry over under either option, so they should save anything they rely on first.
3. **The transition.** State that when the window closes, a person who hasn't chosen gets a fresh account by default, and that the current personal account is deactivated.
4. **What to expect.** Tell them that a reminder showing their deadline will arrive by email and inside the product.
5. **Questions.** Name the administrator or help channel that people should contact.

The help center article "Respond to an Enterprise domain claim on your Claude account" shows what members with personal accounts see, which helps you describe the experience accurately.